**Q: Swapped the model string to `claude-opus-5-6` and now I'm getting 400s. Same code ran on my older model. What gives?**

Changing the ID alone may not be enough. Claude Opus 5.6 has request requirements, and some settings can make the API answer with a 400 error. Look first at forced tool use, prefill, and sampling parameters, which Anthropic names as examples of settings that can trigger it. The Claude Opus 5.6 migration guide collects them under the heading "Request requirements", so compare your request body against that list.

Data retention is a separate possible cause. Claude Opus 5.6 requires 30-day retention unless your organization is eligible to use it with zero data retention, and a Claude API request that misses this requirement also gets a 400.